**Q: I already set up litigation-legal and I'm about to add another plugin from claude-for-legal. My understanding is that I can reuse the company background I entered rather than typing it again. Right?**

Yes, that's right. In the `litigation-legal` plugin, the practice profile is the file at `~/.claude/plugins/config/claude-for-legal/litigation-legal/CLAUDE.md`, and by convention its first section is headed:

```
## Company profile
```

If you run other `-legal` plugins from Anthropic's claude-for-legal repository, the plugin's README says you can copy that section across rather than re-entering the same context. Its place at the top of the file makes it easy to find. The reuse is a copy that you make yourself.